**PR Steward: setup levels and permissions**

PR Steward is a Claude feature that pushes commits to GitHub pull requests to address review feedback and attempts to fix failing checks and merge conflicts. Setup happens at two levels and in a fixed order: it is turned on first for the Claude organization, and then for each repository where it should work. The person doing the setup needs either an Owner role in the Claude organization or the Claude Ship Admin permission.